A graduate student finds a Claude Code add-on posted by a stranger online. It promises a handy tweak, and she assumes it would run in some walled-off space where it can't touch her files.

If the add-on contains a mod, that assumption is wrong. Mods are small TypeScript functions that change how Claude Code works, introduced by Anthropic on October 1, 2026. They are not sandboxed. A mod runs with the same access to her machine that Claude Code itself has.

Anthropic's advice follows from this: install mods only from sources you trust, "the same way you'd install any code on your computer." For the student, the test is whether she would run this stranger's program directly on her laptop. If she wouldn't, she should not install the mod.